**I hold down the space bar in Claude Code to talk and nothing records. How do I figure out what's wrong?**

Watch the prompt input while you hold `Space`, because what appears there separates two causes.

If spaces keep piling up, voice dictation is probably off. Run `/voice hold` to enable it in hold mode, where you record by keeping the key pressed.

If one or two spaces show up and then nothing more happens, dictation is on but the hold isn't being detected. Claude Code needs key-repeat events from your terminal to recognize a held key, so detection fails when key-repeat is disabled at the OS level. Run `/voice tap` to switch to tap mode (tap to start, tap again to send), which avoids the key-repeat requirement.